Before committing a firmware-analysis product to a model, an engineering manager wants to know how long the team can build on it without a forced swap. Her planning sheet has three empty cells: launch date, current state and earliest shutdown.

For Claude Mythos 5.2 (`claude-mythos-5-2` on the Claude API) all three can be filled. The model was released on November 9, 2026. Its status is Active (verification required), meaning that only organizations verified through Anthropic's verification programs can use it. Retirement will come no sooner than November 9, 2027, one year after release. That date is a floor and not a scheduled shutdown, so she should label the cell "earliest possible retirement". Anthropic's Model deprecations page lists the lifecycle status and retirement commitments for every Claude model, which gives her somewhere to check again later.